**We tag standalone chats and Claude Code sessions too, but my cost query grouped by `tags.claude_project[cost_code]` seems to ignore them. Why?**

That grouping counts projects only. In the Analytics API cost report for Claude Enterprise (beta), `tags.claude_project[cost_code]` covers spend tagged through projects, while `tags.claude_apps[cost_code]` counts the tag across projects, chats and sessions. Switch the `group_by[]` parameter on `GET /v1/organizations/analytics/cost` to capture all three:

```
group_by[]=tags.claude_apps[cost_code]
```

Replace `cost_code` with your own tag's name as it was entered when the tag was created. If you also filter by tag, note that the filter text travels in the URL, so it may appear in request logs.